`power-bi-power-query` is a review skill that comes with Power BI Skills - Automations.app, a plugin listed in the Claude marketplace. The listing states that it reviews Power Query M transformations for Power BI. Four further items are part of the same review according to that description: data types, joins, query folding, and data quality.